# Approving a plan in Claude Code's plan mode

Plan mode is the Claude Code permission mode in which Claude researches a task and proposes changes before starting the work. A permission mode decides what Claude may do without asking you first. Once the plan is finished, Claude shows it and asks how to continue.

The approval prompt offers three answers:

1. **Yes, and use auto mode** accepts the plan and starts the work in auto mode, where a classifier model reviews actions in your place.
2. **Yes, manually approve edits** accepts the plan and lets you review every edit one at a time.
3. **No, keep planning** leaves the session in plan mode so that you can tell Claude what to change.

The wording of the auto mode option depends on the session. Where auto mode isn't available, it appears as **Yes, auto-accept edits**. In a session started with bypass permissions enabled, it appears as **Yes, and switch to BYPASS PERMISSIONS (no further prompts) for this session**. Read the label before you select it, because the label names the level of oversight that you are agreeing to.

Either "Yes" answer does two things at once. The session leaves plan mode, and it moves to the permission mode that the selected option describes. Claude then begins editing files.

A plan that is nearly right doesn't need another round of conversation. Pressing `Ctrl+G` opens the proposed plan in your default text editor, where you can rewrite it yourself before Claude goes ahead. Use **No, keep planning** when you would rather describe the change and have Claude revise the plan.